**How a slash command should check inputs and respond to problems**

Checks in a Claude Code slash command should come early, before the main work. If something is wrong, the error message should be helpful and the command should suggest a corrective action, as a sample deploy command does by naming the valid environments and showing its usage. Edge cases should be handled gracefully as well. These four recommendations are the validation best practices given by the plugin-dev plugin's command-development skill.